Stopping short because the context window is nearly full serves no purpose when the surrounding agent software compacts context or lets it be saved to external files, as Claude Code does. Current Claude models, including Claude 4.6 and later and Claude Haiku 4.5, might still do it at times unless told how the harness behaves. Consider adding Anthropic's sample prompt for managing context limits:

```text
Your context window will be automatically compacted as it approaches its limit, allowing
you to continue working indefinitely from where you left off. Therefore, do not stop
tasks early due to token budget concerns. As you approach your token budget limit, save
your current progress and state to memory before the context window refreshes. Always be
as persistent and autonomous as possible and complete tasks fully, even if the end of
your budget is approaching. Never artificially stop any task early regardless of the
context remaining.
```